**Q: I've started job hunting and I already use Claude every day. Is there some way to look through real job postings from inside it?**

Yes. The Claude marketplace on claude.com lists a ZipRecruiter plugin for this purpose. Its listing describes it in one line: "Search ZipRecruiter jobs and apply without leaving Claude." The plugin finds jobs on ZipRecruiter that are hiring now, and it covers remote, part time and full time positions, including jobs near you. Searching and applying both happen in the conversation, with one exception: when a job is hosted on a company's own website, you finish the application on that site. The plugin's marketplace page has an "Add to Claude" button.